**Q: In the config-guide skill for @Claude, which file explains inheritance, and which one handles credentials?**

Those are two different reference files in the config-guide skill of the claude-tag-troubleshoot plugin. For inheritance, the file is `agents-and-scopes.md`, which covers agents, agent scopes, the resolution chain and per-field inheritance. Credentials belong to `identity-profiles.md`, whose topics are identity profiles, scopes, rules, credentials and repo permissions.

The word "scopes" appears in both lists: the skill's index assigns agent scopes to `agents-and-scopes.md` and lists scopes again among the topics of `identity-profiles.md`. A question about repo permissions or rules for @Claude also goes to `identity-profiles.md`.